**Do workers automatically follow us to a self-hosted Claude Managed Agents server?**

*We've been running self-hosted sandboxes with the hosted service for a while. Now we're standing up our own server. Either the workers get picked up by it automatically or we rebuild the fleet from scratch. Which is it?*

Neither one. A self-hosted Claude Managed Agents server has its own workers, along with its own database, so existing workers need reconfiguring before they serve it. You don't have to replace them, though: workers that already run self-hosted sandboxes with the hosted service can be pointed at your server. The server starts empty and doesn't support cloud environments, so create a `self_hosted` environment there and keep a worker polling it.